A chief technology officer at a growing startup worries that shipping more code will mean undoing more of it. He asks whether any company has raised its output without having to roll back more changes.

Anthropic reports such a result in its description of the November 18, 2026 webinar "How the Claude Code team does code review." By Anthropic's account, it cut its revert rate, meaning how often merged changes get undone, by more than 40% even as merged pull requests more than doubled. The description also says how the work was divided: most of the reading moved to machines, and human attention was focused where the risk is. These figures are Anthropic's own claim about its own results. The session, led by Claude Code PM Morgan Westlee Lunt, was announced as walking through how the company achieved them.